**Q: A teammate says stored request data under Enterprise Frontier Safeguards only ever lands in our own bucket and gets cleared if we reconfigure. Is he right?**

He's wrong on both points. After your organization gets access to Enterprise Frontier Safeguards (EFS, in beta), workspaces configured to retain data may keep copies of your API requests and responses. That covers workspaces that retain data in Anthropic-managed storage as well as those that use your own bucket.

Reconfiguring doesn't clear anything either. Copies that were already kept remain after you change workspace or organization settings. Reading them is restricted as well: your team can open a copy only if you connect **Safety Case and Transcript storage** or if Anthropic flags that copy for your review.